**Q: Could I see every top-level key of a hillclimb v2 state file in one place, marked required or not?**

Hillclimb's `state.json`, the file that the adapter hands to the report renderer, is JSON with `snake_case` field names. Its top-level shape, with `?` marking optional keys:

```ts
{
  schema: "hillclimb/v2",
  source?: { path, n_files, content_sha, generated_at },
  metrics: Metric[],           // required
  perf_fields?: PerfField[],
  variants: Variant[],         // required
  examples: Example[],         // required
  metrics_md?: string,
  summary?: { /* ... */ },
}
```

The `schema` value identifies the format as version 2. Three arrays are required: `metrics`, `variants` and `examples`. You can leave out `source` (provenance), `perf_fields` (runtime fields to surface), `metrics_md` (a markdown rubric) and `summary` (narrative and split scores).